# Design note: what each credential covers in self-hosted Claude Managed Agents

This note describes the credentials around a self-hosted Claude Managed Agents deployment, in which we run the server, the database, the sandboxes, and the workers that run agent tools.

**Origins.** Each credential that the server accepts was set or created by us, issued by our identity provider, or generated by the server, like the token handed to a worker with each piece of work. Anthropic neither issues nor holds any of them.

**Callers.** To keep callers apart inside the deployment, we turn on single sign-on and map groups to the `developer` or `user` role. The server API key stays with administrators.

**Agent code.** A role limits only what a caller requests with their own token. Code run by an agent can call the server with whichever credentials its sandbox holds. An environment key, for example, can read events and post tool results in every session in its environment. Each session therefore runs in its own sandbox without that key, as in Anthropic's get-started and Kubernetes stacks.

**Workload authorization grants.** A grant names the agent and not a user. Its contents are the agent's ID, a tenant ID, a workspace ID, and any scope and authorization server tenant (`aud_tenant`) set on a `wag` vault credential. In the documented grant setup, both the tenant ID and the workspace ID are always `default`.

**Tokens in MCP answers.** The server doesn't always strip an access token that an MCP server writes into an answer, such as a tool result. A token left there enters the session history. The inference provider that answers model calls receives it, and so do workers, the database, its backups, and anyone able to read the session.